The API versioning policy lets the Claude API expand the values inside its error objects and introduce new `type` values. The error codes found at `error.details.error_code` can grow as well; the full list is under `ErrorDetails` in the API reference. A handler therefore needs a fallback path: when an error has no code, or has one the application does not recognize, decide what to do from the error's `type` or from the HTTP status.